Dana handles internal communications at a retail chain. IT tells her that staff will soon log in to Claude through the company's identity provider and suggests a short note to the few teams on the company plan, sent once the switch is done.

Anthropic recommends a wider and earlier message. Before implementing single sign-on (SSO) for a Claude or Claude Console organization, notify all employees about the upcoming migration, and give them a clear timeline for when the change will occur. The change can reach people outside those few teams: anyone with an existing Free, Pro, Team, Max or Ultra account on the verified company domain who isn't added to the SSO application loses access if "Require SSO for Claude" is enabled. Dana's announcement should therefore go to everyone, ahead of the change, and state when it happens.